**No new prompt after resetting microphone access**

macOS does not show a new microphone permission prompt to a process that is still running. This matters for Claude Code voice dictation: you can reset the terminal's permission with `tccutil reset Microphone <bundle-id>`, close all of its windows, and still get no prompt from `/voice`, because the terminal app itself never exited. To end the process, quit the terminal app with Cmd+Q, then open it again before starting Claude Code.